**Which headers an eligibility list download accepts**

A request for an eligibility list version's file on the Claude API (`GET /v1/user_profiles/eligibility_lists/{eligibility_list_id}/content`, the Download Eligibility List endpoint, for approved platforms only) has one header whose content the beta makes mandatory and two further headers that are optional. The mandatory content is `platform-efs-attestation-2026-11-05`, sent in `anthropic-beta`. The two optional headers both take strings, and their names are `anthropic-version` and `anthropic-workspace-id`.